Dana runs a small server that lets Claude reach her firm's contract files through the Model Context Protocol (MCP), an open standard for connecting applications to tools and data. Her colleagues each keep a text file of instructions they paste in whenever they want a contract cleaned up, and every version is worded differently.

The feature that fits is MCP prompts. A prompt in an MCP server is a pre-built, high-quality set of instructions that client applications can use in place of text written from scratch. It works like a carefully crafted template, meant to give better results than users might come up with on their own. Dana writes the cleanup instructions once, defines them as a prompt on her server, and the clients her colleagues use can offer that prompt instead of relying on their pasted files.